Port 3000 is the fallback for the sample server whenever `process.env.PORT` is not set:

```javascript
const PORT = process.env.PORT || 3000;
app.listen(PORT, () => console.log(`Server running on port ${PORT}`));
```

That server is launched with either of two npm scripts, `start` (`node server.js`) or `dev` (`nodemon server.js`). It relies on express ^4.18.0, cookie-session ^2.0.0, axios ^1.6.0 and dotenv ^16.0.0. This is the project setup of the Hello World Zoom App, the quick-start example shipped in the partner-built Zoom plugin for Claude.